A veterinary clinic chain has just connected its company login to its Claude Team plan. The operations manager, Owen, expected new hires to appear in Claude by themselves, but a receptionist who started this week hasn't been added.

Enabling single sign-on (SSO) leaves one more decision: how users join the organization. That choice is made in the **User provisioning** section of the **Organization and access** settings (claude.ai/admin-settings/organization). The default is **Invite only**, under which users are added and removed directly in the Claude or Claude Console settings.

If Owen is content to manage membership by hand, he keeps Invite only and adds the receptionist in the Claude settings. If he wants automation, he can choose Just-in-Time (JIT) provisioning, which provisions users at first login, or look into SCIM directory sync. SSO is available for Team plans, Enterprise plans and Console organizations.